A data-migration agent works through dozens of tool calls per job while a user watches a status panel. With an earlier model the panel stayed silent for long stretches, so the developer added a rule to the prompt:

```text
After every 3 tool calls, summarize progress
```

Now the product is moving to Claude Sonnet 5, and the developer is reviewing which workarounds to carry over.

This one is worth trying to remove. Over long agentic traces, meaning extended runs of reasoning and tool calls on one task, Claude Sonnet 5 gives the user regular updates of higher quality without being forced. Scaffolding that compels interim status messages may no longer be needed. The developer can delete the line, run a few typical migrations on Claude Sonnet 5, and read what appears in the panel.